**My Claude Code mod relied on a hook's `.catch` being consulted when the hook's own calls triggered events. It stopped firing. Why?**

The rule for `.catch` was narrowed in Claude Code 2.1.301 (October 15, 2026). A mod hook's `.catch` handler was changed to run in only two cases: when the hook throws and when the hook times out.

Events raised beneath the hook's own calls, the case you depended on, began skipping that hook without asking its `.catch`. The handler is therefore no longer a place to react to those nested events. Keep in `.catch` only the logic meant for a thrown error or a timeout.